Suppose an administrator attached a set of repositories to the Slack defaults, the organization-wide values set in claude.ai, or through a rule that covers many channels. An auditor sees either attachment only by looking in claude.ai. The reason is the scope of Bundle targets in the Claude Tag API (beta, Claude Enterprise organizations only). A Claude Tag Bundle is a named set of access such as connectors and repositories, and its targets record just two kinds of attachment: a Slack channel or a Slack workspace.